A part-time finance adviser is drafting next year's software budget for a client, an early-stage company that builds grading tools for teachers. The client is a member of Anthropic's founder program, and the adviser needs a figure for how much the outside deals attached to that membership could be worth.

Claude Startups members can access discounts and credits worth up to $45,000. These come from companies building with Claude, and Anthropic presents them as tools to run an AI-native company. The figure is a ceiling, stated as "up to $45,000," and it covers discounts as well as credits, so the adviser should enter it as a maximum value. The benefit belongs to members of Claude Startups, which is Anthropic's program for early-stage founders building on Claude.